After a first successful task in Claude, each employee should end up with a skill they depend on and an installed plugin. The main route is a departmental workshop led by a champion, where nobody leaves without having built a skill for their real job. A weekly 30-minute drop-in lets the champion unblock stuck users, a featured skill goes into the team channel each week with a short video, and champions from different departments show their work to one another monthly. Anthropic groups these methods as the Enablement phase of a Claude rollout.